A clinical-trial-forecast run, carried out by agents in Claude Science to estimate a registered trial's probability of success, sends data beyond the user's computer in two ways that its README names. First, what the agents read is sent to Anthropic. Second, any web search or connector that the user allows receives the agents' queries. The skill is published in the anthropics/life-sciences repository on GitHub.